Six things make up the comprehensive analysis of a decision that the claude-cookbooks chief of staff agent requests in one of its commands. They are the total cost, both one-time and recurring; the effect on monthly burn rate; the change in runway, counted in months; an ROI analysis where one applies; alternative options to consider; and risk factors. The Claude Agent SDK slash command that lists them is `budget-impact`.